**Breaking changes in Anthropic's Python package: is there one list I can check my code against?**

*I inherited a script that imports the Anthropic Python SDK at a 0.x version. Before I touch it, I want to know what stops working on 1.x, and I don't want to guess from error messages.*

Use the migration guide in the SDK's GitHub repository:

```
https://github.com/anthropics/anthropic-sdk-python/blob/main/MIGRATION.md
```

It is the authoritative change list for the Python SDK's move from 0.x to 1.x. Every breaking change appears there with before/after code, meaning the 0.x form together with the 1.x form that replaces it. Read through the "before" snippets, search your script for each pattern, and rewrite the matches to follow the "after" snippets.